Looking for a room in Hanoi, a flat in Ho Chi Minh City or a house in Da Nang, or anywhere else in Vietnam, can be done on eno.vn from Claude Code, and a question can then be put to the landlord of a place. The Eno.vn plugin assigns this job to its find-a-rental skill, which is meant for people seeking somewhere to rent.